**`customer_type` and `subscription_type` in the Claude Code Usage Report**

`customer_type` and `subscription_type` describe the account behind a record in the Claude Code Usage Report, served by the Claude API's beta endpoint `GET /v1/organizations/usage_report/claude_code`. `customer_type` is `"api"` for API customers and `"subscription"` for Pro/Team customers. `subscription_type` is optional and gives the tier for subscription customers, either `"enterprise"` or `"team"`. For API customers, `subscription_type` is `null`.